**Platform status of structured outputs**

Structured outputs, the Claude feature for responses that follow a JSON schema, are stable on seven platforms: the Claude API, Amazon Bedrock, Amazon Bedrock (bedrock-runtime), Claude Platform on AWS, Claude Models on Google Cloud (Anthropic managed), Claude Models on Google Cloud (Google managed), and Microsoft Foundry. The status is the same on each one.